The `session` object in a response from the Compliance API's GET `/v1/compliance/apps/sessions/local/{local_session_id}/messages` describes the local session that the returned messages belong to. In the example response its `type` is `compliance_local_session` and its `id` begins with `clls_`. One field is never populated here: `user.email_address` is always null, because the messages endpoint does not resolve email addresses.